**Can a hook name my Claude Code session for me when I send a prompt?**

Yes, through a `UserPromptSubmit` hook, which is the hook type tied to submitting a prompt. Claude Code 2.1.94, released April 7, 2026, added the `hookSpecificOutput.sessionTitle` field to these hooks for setting the session title. Have your hook put the title it wants in `sessionTitle` under `hookSpecificOutput`. The release added this field to `UserPromptSubmit` hooks specifically, so write the title-setting logic in a hook for that event.